**Q: Do I have to publish my Claude Desktop extension in the official directory, or can I just send it to a few teammates? And how do they get new versions?**

Publishing is optional. A desktop extension is a local MCP (Model Context Protocol) server packaged as an .mcpb file, and you can share that file directly with particular users or teams. Submitting to the official directory is the option for reaching a broader audience. The choice affects updates. Extensions from the official directory update automatically by default. Privately distributed ones don't, so your teammates must manually install each updated .mcpb file you send them.